**"Send now" in Claude Code (ctrl+enter or ctrl+x ctrl+s)**

"Send now" is the Claude Code action triggered by ctrl+enter or by ctrl+x ctrl+s. Its effect on work in progress changed in Claude Code 2.1.281 (September 23, 2026). Previously it cancelled the turn. Since that release, it moves any tools that are running to the background instead.